**Deciding that a Claude Code task is finished**

If "done" must depend on something the user configured and not on Claude's own judgment, the deterministic options in Claude Code are running tests, running a typecheck, a `Stop` hook, and CI. Where Claude's assessment is acceptable, a user can request evidence, use `/goal`, or use `/code-review`. Those three are non-deterministic, since the decision about completion remains with Claude.